When a self-hosted Claude Managed Agents sandbox (beta) uses a working directory other than `/workspace`, the agent's system prompt needs an edit that tells Claude where the skill files are. The location moves with the working directory, because the worker (the process that serves sessions on your host) downloads skills relative to it. For a worker whose working directory is a `workspace` folder in your home directory, the skills land in that folder's `skills` subfolder. The general pattern for a skill's location is `<workdir>/skills/<name>/`.